**Q: Already on Claude Sonnet 5.5. Apart from the steps everybody does, what's specific to me when moving to Claude Sonnet 5.6?**

Three items go beyond the steps that every starting model shares:

* If Claude Sonnet 5.6 rejects an advisor that you have configured, replace it, and expect the advice to be encrypted.
* Keep batch requests to 128,000 output tokens or fewer.
* On the Claude API, shift heavy traffic to the new model gradually.

One rule also affects how you roll out the changes in Messages API code. When a migration step modifies your system prompt or your tools, apply it in new conversations instead of ones already in progress. Claude Sonnet 5.6 returns errors by default for edits to earlier turns.